**Design note: two workers for one Managed Agents session in Go**

An application that uses custom tools with Claude Managed Agents can split the work between the Go SDK's session tool runner and an event loop written by the application, called `followSession` here. Both use the beta sessions API.

*Why two workers.* The runner executes allowed custom tool calls, but it neither sends tool confirmations nor surfaces the agent's messages. Those duties belong to `followSession`. It sends the `user.message`, reads the agent's messages, and answers calls whose evaluated permission is `ask`, meaning paused for an allow or deny decision. It does not run the tool.

*How their lifetimes connect.* One cancellable context joins them:

```go
runCtx, stop := context.WithCancel(ctx)
go func() {
    defer stop()
    followSession(runCtx)
}()

runner := client.Beta.Sessions.Events.NewToolRunner(runCtx, session.ID, anthropic.SessionToolRunnerOptions{
    Tools:   []anthropic.BetaTool{runTests},
    MaxIdle: anthropic.Ptr(time.Duration(0)),
})
defer runner.Close()
```

The tool `runTests` is the application's custom tool. When `followSession` returns, the deferred `stop()` cancels `runCtx`, and the runner stops. The zero `MaxIdle` means that the runner has no idle timeout of its own.

*Consequence for the loop.* Although the runner reconnects by itself, `followSession` cannot simply return when its connection drops, since that would end the runner too. It has to reconnect until the turn is over.

*Version decision.* The project uses the latest Go SDK. With an older runner, a call that was denied can still be executed.